**Code review: reading a Claude response in Ruby**

A pull request adds this code, which calls Claude Opus 5.6 through the Anthropic Ruby SDK:

```ruby
message = client.messages.create(
  model: :"claude-opus-5-6",
  max_tokens: 16000,
  messages: [{ role: "user", content: "What is the capital of France?" }]
)

message.content.each { |block| puts block.text }
```

**Comment 1: the request is fine.** A Symbol for the model, `max_tokens: 16000` and an array of message hashes make up the standard shape for `client.messages.create`.

**Comment 2: the loop can crash.** `message.content` is an array of different block classes, among them TextBlock, ThinkingBlock and ToolUseBlock. Calling `.text` on anything other than a TextBlock raises `NoMethodError`. Leaving `thinking` out of the request gives no protection: on Claude Opus 5.6, as on Claude Sonnet 5.6 and Claude Opus 5.5, thinking is always on, and omitting the parameter is equivalent to sending `{ type: "adaptive" }`. Turning it off is no workaround either, because `{ type: "disabled" }` gets a 400 on those three models at any effort, and a thinking budget does too.

**Comment 3: the follow-up commit prints nothing.** The author tried `if block.type == "text"`. In this SDK `.type` returns a Symbol, so a String comparison never matches.

**Suggested version:**

```ruby
message.content.each do |block|
  case block.type
  when :thinking then puts "Thinking: #{block.thinking}"
  when :text then puts "Response: #{block.text}"
  end
end
```

Thinking blocks carry their content in `block.thinking`, and text blocks in `block.text`.